Measurements and the links that point to ontologies and schemas are kept in separate places in the hierarchical format described by the instrument-data-to-allotrope skill of Anthropic's bio-research plugin. The links go in a part named the manifest, while the measurement values themselves, organized by technique, go in a part named the data. Together these two parts make up a document in the Allotrope Simple Model (ASM), the JSON-based standard for laboratory instrument data.